Testing 3-5 sample links with Ctrl+Click confirms that an initiation report's hyperlinks work. All URLs must be clickable, never shown raw. Presentations point to PDF URLs, press releases to the company's investor relations (IR) page, earnings transcripts to company IR or Seeking Alpha, and SEC filings to the EDGAR viewer, while industry reports get links when publicly available. Bloomberg and FactSet data, being subscription data, are tagged "(subscription required)". The Quality Control Checklist for Initiation Reports in Anthropic's initiating-coverage skill (anthropics/financial-services) labels these hyperlink rules mandatory.